Priya runs platform engineering at a logistics firm. Her team wants a script that controls which non-human identities belong to each Claude workspace, and she needs to know which operations she can automate.

The Claude API's beta organization API covers this with five Service Accounts endpoints, which manage service accounts as members of a workspace. The operations are List, Create, Get, Update and Delete Service Account Workspace Member, and every one sits under the same base path:

```
GET    /v1/organizations/workspaces/{workspace_id}/service_accounts
POST   /v1/organizations/workspaces/{workspace_id}/service_accounts
GET    /v1/organizations/workspaces/{workspace_id}/service_accounts/{service_account_id}
POST   /v1/organizations/workspaces/{workspace_id}/service_accounts/{service_account_id}
DELETE /v1/organizations/workspaces/{workspace_id}/service_accounts/{service_account_id}
```

The first two act on the collection (List, then Create), and the last three act on one member (Get, Update, Delete). Priya's script must authenticate with an OAuth access token carrying the `org:admin` scope, because Admin API keys are not accepted.